**Briefing: plans, contact points and terms for the S&P Global plugin**

*What it is.* The S&P Global plugin is a partner-built plugin kept at `plugins/partner-built/spglobal/` in Anthropic's anthropics/financial-services GitHub repository. It packages pre-built skills, which are plain markdown files that a model loads as context, for financial professionals who work with S&P Global data. Its README describes three skills: Tearsheets, Industry Transaction Summaries and Earnings Previews.

*What is planned.* Under the heading "What Comes Next", the plugin's makers write: "We are actively building additional skills and plugins across a range of financial workflows." This is the makers' own statement about work in progress. They add that they would love to hear what would be most useful to users.

*How to reach the makers.* Two channels are offered for general questions, feedback or partnership inquiries. One is the email address commercial@kensho.com, and the other is opening an issue in the anthropics/financial-services repository. A user who wants a skill for a workflow that the three existing skills do not cover can send that suggestion as feedback through either channel.

*Terms of use.* The plugin is licensed under the Apache 2.0 License. Unless applicable law requires otherwise or something else is agreed to in writing, the software is distributed on an "AS IS" basis, with no warranties or conditions of any kind, either express or implied. The README separately warns that generated outputs and data are not guaranteed to be correct and tells users: "Always verify outputs generated by an LLM for correctness."